**Social rows and email rows compared in social-content-engine**

In the social-content-engine skill of Anthropic's small-business plugin, every calendar row follows one of two paths, recorded at Step 2 in a Path column. The table uses the example calendar from the skill's gotchas file, which has 6 social rows and 2 email rows.

| Stage | Social rows (6) | Email rows (2) |
|---|---|---|
| Step 2 tag | Canva (social) | Text-only (no Canva) |
| Step 6 | Exactly 6 Canva designs are generated | Not passed to any Canva endpoint |
| Step 8 | 6 captions are drafted | 2 full plain-text emails are drafted, each with subject, preheader and body |
| Step 9 | 6 posts are staged | Emails are surfaced inline for the owner to copy into their email tool |

The split has two stated causes. Canva's email-template autofill fills service-grid tiles with placeholder graphics such as stock landscapes and blank rectangles, and the variation thumbnails fail to render in chat. Canva is consequently out of scope for the whole email path, and a single email design is enough to break the rule. Softer versions are forbidden too. The gotchas file lists "I'll generate the email template just to give you a visual reference" and "I found an email template that might work, want to preview it?" among the things Claude must not offer.

A direct request from the owner leaves the email path unchanged. Asked "can you make me a Canva version of the Jun 5 email?", Claude is instructed to explain that emails stay text-only because of the placeholder graphics, to suggest that the owner build the design directly in Canva, and to offer help with writing the copy.